Looking at a blank template, a junior banker sees one bright yellow shape reading "Insert X here" and one muted area reading "Click to add text". He cannot tell whether to delete both, keep both or treat them differently.

Anthropic's financial-services repository, in the Pitch Agent plugin's pitch-deck skill, separates two kinds of PowerPoint placeholder. Instruction boxes have bright colors such as yellow or orange, guidance text and white or light text on a colored background. The entire shape is deleted, and new content is created with production formatting. Layout placeholders belong to the slide master or layout, use neutral colors matching the theme and say "Click to add text". The shape is kept and only its text is replaced.

When uncertain, check whether the shape exists on an empty slide from the same template: layout placeholders persist, while instruction boxes are regular shapes.